Which call should raise a Claude Enterprise member's cap? It depends on whether the member has already asked for more and whether that request should be closed. Setting the new amount directly changes the cap while the request stays pending; that is the behavior of `POST /v1/organizations/spend_limits`. To close the request and write the member's individual cap together, the Spend Limits API provides `POST /v1/organizations/spend_limit_increase_requests/{id}/approve`, which takes the request's ID in the path and the new cap as `amount`.